**What does the k12-lesson-differentiation skill say about drawings like number lines and cut-out pieces on printed pages?**

The skill, part of anthropics/k12-teacher-skills, gives Claude three rules for these printable Design pages. First, a number line or any other drawing keeps its end labels and marks inside its own box with room to spare, because whatever touches the edge gets cut off. Second, cut-outs are drawn at true size. Third, nothing that only works on a screen is placed on a page, since these pages are meant to be printed in black and white and often photocopied.